Two workspaces keep a weather-briefing vendor's qualifying and non-qualifying clients apart on the Claude API. The vendor is adding Microsoft Foundry, and its developer wonders what plays the same role there.

The unit that separates end customers (client companies) eligible for zero data retention (ZDR) from ineligible ones depends on the platform:

| Platform | One per group | Send to the Anthropic account team |
| --- | --- | --- |
| Claude API, Claude Platform on AWS, Claude Models on Google Cloud (Anthropic managed) | Workspace | |
| Amazon Bedrock | AWS account | Each group's account IDs |
| Claude Models on Google Cloud (Google managed) | Google Cloud project | Each group's project numbers, saying which group each serves |
| Microsoft Foundry | Azure subscription | Each group's subscription IDs |

On Microsoft Foundry, the vendor needs two Azure subscriptions, and eligible end customers belong in one that has Legacy ZDR. The split applies to the models that the vendor's terms cover.